# Troubleshooting: deployment and vault requests from the Anthropic Go SDK

These entries cover `client.Beta.Deployments` and `client.Beta.Vaults`, two beta services in anthropic-sdk-go.

**A mock server expects PUT or PATCH for updates and never matches.** Both services update with POST. `Deployments.Update(ctx, deploymentID, BetaDeploymentUpdateParams)` posts to /v1/deployments/{deployment_id}, and `Vaults.Update(ctx, vaultID, BetaVaultUpdateParams)` posts to /v1/vaults/{vault_id}. The matching `Get` methods send GET to those same paths.

**The logs show POST requests, and creates look like updates.** Check for an ID in the path. `Deployments.New` (with `BetaDeploymentNewParams`) sends POST /v1/deployments, and `Vaults.New` (with `BetaVaultNewParams`) sends POST /v1/vaults. `New`, `Get` and `Update` return `*anthropic.BetaManagedAgentsDeployment` on the first service and `*anthropic.BetaManagedAgentsVault` on the second.

**A `List` result won't assign to a slice.** The value is a page cursor. `Deployments.List(ctx, BetaDeploymentListParams)` calls GET /v1/deployments and returns `*pagination.PageCursor[anthropic.BetaManagedAgentsDeployment]`. `Vaults.List(ctx, BetaVaultListParams)` calls GET /v1/vaults and returns `*pagination.PageCursor[anthropic.BetaManagedAgentsVault]`.

**The compiler finds no `Resume` method on deployments.** The counterpart of `Pause` is `Unpause`. Each takes `deploymentID` and its own params type and returns `*anthropic.BetaManagedAgentsDeployment`:

```go
// POST /v1/deployments/{deployment_id}/pause, BetaDeploymentPauseParams
dep, err := client.Beta.Deployments.Pause(ctx, deploymentID, pauseParams)
// POST /v1/deployments/{deployment_id}/unpause, BetaDeploymentUnpauseParams
dep, err = client.Beta.Deployments.Unpause(ctx, deploymentID, unpauseParams)
```

**The result of deleting a vault won't fit a vault variable.** `Vaults.Delete` takes `BetaVaultDeleteParams`, sends DELETE /v1/vaults/{vault_id}, and returns a distinct type, `*anthropic.BetaManagedAgentsDeletedVault`. `Vaults.Archive` is the call that returns `*anthropic.BetaManagedAgentsVault`. It takes `BetaVaultArchiveParams` and sends POST /v1/vaults/{vault_id}/archive.